**Which reports can NumbersGame MCP pull? Totals only?**

More than totals. According to its Claude marketplace listing, NumbersGame MCP pulls the standard financials from QuickBooks Online and Xero into Claude:

- P&L (profit and loss)
- balance sheet
- cash flow
- trial balance
- general ledger
- AR and AP aging (accounts receivable and accounts payable)
- transaction lists

From any of these you can drill from a total straight into the transactions behind it. A figure on the P&L, for example, can be opened up to show the individual transactions that make it up.